# How to take an MCP connector from testing to a published Claude directory listing

An MCP connector is a Model Context Protocol (MCP) server that people install so Claude can use its tools. These steps are for an author submitting one to the Claude connector directory through the developer portal.

1. **Run each tool in the MCP Inspector.** Use the Inspector (https://modelcontextprotocol.io/docs/tools/inspector) to call every tool the server exposes. A tool called with valid parameters has to return a successful response, and a bare error such as "Internal Server Error" with no detail fails review.

2. **Repeat the exercise inside Claude.** Add the server as a custom connector in Claude and go through all of the tools again. Both passes belong before submission, so finish them before opening the portal.

3. **Confirm your testing in the portal.** When you reach the **Test & launch** step, the portal asks you to confirm that you exercised every tool through the MCP Inspector and as a custom connector in Claude.

4. **Submit the server.** Anthropic runs an automatic scan for policy compliance. The default outcome is approval under the Community label, one of the directory's two labels (the other is Verified).

5. **Publish.** Approval and publishing are separate actions. Once the server is approved as a Community connector, you are the one who publishes it.

6. **Follow the review.** After submission, manage your directory listing to see the current review status and to read any feedback that reviewers leave.